**Q: Do I need Claude to write a full profile for every single node in my knowledge graph? And where do I keep the results?**

The Claude Cookbook knowledge graph guide profiles only the hub nodes, which its Python code picks as the three nodes with the highest degree (number of connected edges) in the NetworkX graph `G`. Each result is saved on the node itself:

```python
hub_nodes = [n for n, _ in sorted(G.degree(), key=lambda x: -x[1])[:3]]
for node in hub_nodes:
    profile = summarize_entity(node)
    G.nodes[node]["profile"] = profile.model_dump()
```

Here `summarize_entity` is the guide's function that sends an entity's source excerpts and relations to `claude-sonnet-5-5` and returns a Pydantic profile with a summary, key facts and a time range. In the Apollo example, the hubs were Apollo 11, the Apollo program and John F. Kennedy Space Center. The other nodes keep their one-line descriptions.